# Three voices on Claude at Advantage Solutions

Anthropic's case study of Advantage Solutions, a retail services provider for consumer goods brands and retailers, quotes several leaders on the company's 2026 adoption of Claude. Each of the three below addresses a different decision.

**Bethany Miles, Chief AI Officer, on governance.** "We needed a central force that was actually thinking about where we were spending time and resources, in order to deploy that in the organization," Miles said. The company created an AI office, which reports into a group of C-suite executives sponsored by the CEO. This steering committee meets regularly to review the portfolio of AI work.

**Arman Hezarkhani, Managing Partner at Tenex, on the platform.** Tenex is the AI transformation firm that worked with Advantage when it chose Claude as one of the platforms to build around. Hezarkhani said Advantage's scale and reach called for enterprise-grade power and reliability, and that "Claude was one of the leading models we could stand up quickly at their scale."

**Dave Peacock, CEO, on purpose and sequence.** "The way I think about AI is simple: it's an enabler," Peacock said. He named three effects: teammates do more meaningful work, leaders make faster and better decisions, and, increasingly, the company will show up for customers "in ways that truly set Advantage apart." He also explained why Claude training began with the executive leadership team: "We chose to start at the top, because you can't ask an organization to transform if its leaders haven't done the work themselves."